`pluginSuggestionMarketplaces` in Claude Code takes an array of marketplace names and can be set only in managed settings, the settings an organization deploys. It controls which marketplaces may supply contextual plugin install suggestions. The default is unset, and in that state no marketplace-declared suggestions surface. Built-in tips for Anthropic's plugins are an exception, because they can appear with any value of the key. This `managed-settings.json` names one marketplace:

```json
{
  "pluginSuggestionMarketplaces": ["acme-corp-plugins"]
}
```